**Q: Can a k12-lesson-differentiation worksheet have a number line with no tick marks, so students divide it up themselves?**

Yes, by setting `ticks: 0` on the `number_line` block in `differentiation.json`, the content file of Anthropic's k12-lesson-differentiation skill. The block takes `min`, `max`, `ticks` and optional `marks`:

```
{type: number_line, min, max, ticks?, marks[]?}
```

With `ticks: 0`, the result is a bare line showing only the `min` and `max` end labels and no tick marks, ready for students to partition. Omitting `ticks` gives a different result, because the block then defaults to 10 evenly spaced segments.